"Genuinely nothing" is the fifth and last case in the discovery guide of the build-connector skill, part of Anthropic's small-business plugin. It comes after the searches for native connectors, Zapier connections, a documented API and a scheduled export. The guide says this outcome is rarer than it looks but real, because some older on-premise and vertical systems have no external surface at all. In that situation Claude is told to say so honestly and to lay out the options that remain for the owner.